**Troubleshooting: tasks fail in a Claude API tool-use eval**

*Symptom.* An agent built with the `anthropic` Python package is fast enough, but too many tasks are graded wrong or finish with no recorded answer.

*Why it matters.* A configuration has to meet an accuracy target as well as a latency target, and both should be set before tuning, based on your product, users and tolerance for errors. The checks below follow the baseline loop in the Claude Cookbook's latency guide, where `m` is the reply from `client.messages.create`.

**Check 1: the stop reason.** Two values end a task at once and score it as wrong:

```python
if m.stop_reason in ("max_tokens", "refusal"):
    break
```

Look at `stop_reason` on the last call of each failed task to separate these from incorrect answers.

**Check 2: replies with no tool call.** Answers in this agent are recorded through tools. The first time the model responds without calling one, the loop sends a reminder as a user message. That happens once per task, and a later reply with no tool call closes the task with nothing recorded.

**Check 3: the shape of the tool results.** When one reply asks for several tools, compare your code with the baseline, where `uses` holds the `tool_use` blocks and `results` their outputs:

```python
blocks = [
    {"type": "tool_result", "tool_use_id": b.id, "content": r}
    | ({"is_error": True} if r.startswith("ERROR: ") else {})
    for b, r in zip(uses, results, strict=True)
]
history.append({"role": "user", "content": blocks})
```

The results share a single user message and keep the order of the calls. Errors are flagged with `"is_error": True`. The `"ERROR: "` prefix is how this example's code recognizes a failed lookup.